Omar administers GitHub for an engineering team. A developer messages him: she wants to put their unreleased plugin up for listing without opening the repository yet, and asks what he has to arrange.

The developer portal for Anthropic's directory (claude.ai/directory/manage) reads a private plugin repository only when three conditions all hold:

1. The GitHub account that the submitter connected on claude.ai can push to the repository.
2. The submitter agrees to the source upload, confirming that the repository's source is uploaded to Anthropic for automated scanning and is visible to Anthropic reviewers.
3. The Claude GitHub App is installed on the repository and connected to the submitter's Claude organization.

Omar can give her account write access and see that the app gets installed, while she agrees to the upload in the portal. The repository must still become public before the plugin is published.